A grant writer at a nonprofit has described his drafting process as a series of steps and set aside a spending allowance for it. Now he wants the steps carried out in order, with the allowance reduced as each one runs and the factual statements challenged along the way.

The Vouch plugin's vouch-run, invoked as `/vouch-run`, executes a vouch pipeline. It runs the stages sequentially and debits the budget per stage. For the work itself, it spawns the vouch-stage subagent, which reads the stage description from `pipeline.md` and writes its result as JSON.

Checking the statements is an optional part of the run: vouch-run can call vouch-adversary on any Claim objects, and vouch-adversary returns those claims with verdicts attached. The grant writer gets ordered execution, per-stage spending and, if he wants it, claim checking.